**Q: I've always just set `Authority` in `AddJwtBearer`. That should be fine for a C# MCP server too, right?**

Only if your authorization server publishes OpenID Connect Discovery metadata, because that is the only kind the `Authority` option looks for. An authorization server that publishes its metadata at an address such as `/.well-known/oauth-authorization-server` won't be found that way.

For this reason the MCP authorization guide's C# server (ASP.NET Core JWT bearer authentication on .NET 10) leaves `Authority` out and gives the full metadata URL through `MetadataAddress`:

```csharp
var metadataUrl = "https://auth.example.com/.well-known/oauth-authorization-server";

builder.Services.AddAuthentication(JwtBearerDefaults.AuthenticationScheme)
.AddJwtBearer(options =>
{
    options.MetadataAddress = metadataUrl;
});
```

Replace the example URL with the address where your own authorization server publishes its metadata.